**Questions and Answers: What tax-season-organizer Offers the Owner Next**

The tax-season-organizer skill belongs to Anthropic's small-business plugin. It prepares a US quarterly tax estimate or a 1099 package for the owner's accountant, and it points to other parts of the plugin at specific moments.

*What is the main suggestion after the packet is delivered?*
The skill treats "close the month" as the natural next step. Running `/close-month` means the next estimate rests on reconciled numbers instead of the raw register.

*Which other follow-ups does it list?*
There are two. "Cash forecast," the `cash-flow-snapshot` skill, confirms that the tax payment clears on its due date. "Who owes me money," the `invoice-chase` skill, applies if collections need to cover that payment.

*Is there a limit on these offers?*
Yes. The skill caps them at three, and it tells Claude to leave out any offer that the owner has already declined during the session.

*What does it offer when the owner wants to use a tool it doesn't name?*
It has Claude offer `build-connector`, and the same applies to a tool that isn't connected. The skill describes its named connectors as "the tested paths, not a wall."

*How does `build-connector` make the connection?*
The connector directory is checked first. Failing that, the connection is made through Zapier. Hand-building against a raw API is ruled out.

*Does a newly connected tool get different treatment?*
No. It becomes an optional connector for the skill like any other, and the same approval gates apply to it.